**All project tags calls fail with `404`**

Suppose no project tags call to the Claude Admin API gets anything but `404`. Three causes can put the beta endpoints out of reach: a request without the `ce-project-tags-2026-10-09` beta header, an organization that lacks access to project tags, or an Admin API key belonging to a parent organization instead of the one holding the projects. To confirm that availability is the problem, keep the key and headers unchanged and list the tag keys. If that call also gets `404`, work through those three causes.